Six months after setting up the Regulatory Legal plugin for Claude, a solo practitioner takes on clients in a new industry. She now needs to follow one more agency. Everything else in her setup still suits her, and she does not want to answer all the setup questions again.

The plugin's `customize` skill fits this case. It offers guided customization of her regulatory practice profile and lets her change one thing without re-running the whole cold-start interview, the setup step that built her watchlist, indexed her policy library and learned her materiality threshold. With `customize` she can adjust the watched regulators, which is the change she needs today. The same skill adjusts the policy library index and the materiality threshold, the bar that the plugin uses to filter its digest.